**Q: Claude in Chrome showed me a proposal before doing anything, and one of the sites in it is wrong. How do I fix that without letting it start?**

Click "Make changes." That rejects the current proposal, and you then prompt Claude again with the corrections you want, such as the right website.

What you're looking at is the plan that Claude creates in the classic side panel when the permission mode is "Manually approve." Claude builds it from your prompt, and it lists the websites you're allowing Claude to access along with the approach Claude will follow. Once the plan looks correct, click "Approve plan" and Claude starts. This step belongs to the classic side panel; in the Cowork side panel Claude doesn't create a plan for approval.